A general counsel inherited a configured contracts assistant from his predecessor. Before he changes anything, he wants to see what is set and how it is organized.

Running `/commercial-legal:customize`, a skill of the commercial-legal plugin in Anthropic's claude-for-legal repository, gives him that view. After reading the config, Claude is told to show a map of the practice profile (the team's stored positions and preferences), grouped, with a one-line summary of each current value. There are nine groups:

1. Company / who you are
2. Risk posture
3. People
4. Playbook positions
5. NDA triage preferences
6. Review preferences
7. House style
8. Workflow
9. Integrations

The skill then has Claude ask: "What would you like to adjust? Pick a section, or describe the change in your own words." He can read the summaries and choose from there.